**A conflict caused by a duplicate name**

Marek, a data engineer at a Claude Enterprise company, tries to publish a package called `sql-helper` and gets a 409 back. He suspects that another team picked the same name first and wants to find their entry.

In the Claude Plugins API, a Plugin's `name` must be unique within its marketplace. Calling Create Plugin (`POST /v1/organizations/plugins`) with a name that is already taken returns a 409 with `error_code` `plugin_name_taken`. When a Plugin holds the name, the response gives that Plugin's ID in `details.plugin_id`. Marek's script treats the field as conditional, since it is included only in that case.

The `name` comes from the manifest, `.claude-plugin/plugin.json`, so Marek edits it there if he wants a separate Plugin. The API excludes Claude Console organizations and organizations with HIPAA readiness enabled.